**Q: How does the reconciliation skill in Anthropic's finance plugin sort open items by how old they are?**

It uses four age buckets. The reconciliation skill, part of the finance plugin in Anthropic's knowledge-work-plugins GitHub repository, tracks the age of each reconciling item, meaning an item that accounts for a difference between the two balances being compared. An item aged 0-30 days is "Current", one aged 31-60 days is "Aging", one aged 61-90 days is "Overdue", and one aged 90+ days is "Stale". The purpose of this aging analysis is to identify stale items that require escalation. Each bucket carries its own action, which runs from monitoring for Current items up to escalation to management for Stale ones.